**Code review: Python request preparation for Claude Fable 5.2**

This helper runs on the Claude API request body before every turn of a conversation. The pull request points it at Claude Fable 5.2.

```python
def prepare(request, turn_number):
    request["model"] = "claude-fable-5-2"
    request["system"] = f"You are a build agent. This is turn {turn_number}."
    request["tools"] = request["tools"][:3]
    if len(request["messages"]) > 40:
        request["messages"] = request["messages"][2:]
    return request
```

**Summary: changes requested.** Claude Fable 5.2 and Claude Mythos 5.2 enforce the API's prefix check with a 400 error. That check asks whether the `system` prompt, the `tools` or any earlier message differs from what preceded a thinking block when the model produced it. A failure reports `The block is bound to a different conversation`.

**The `system` line.** The turn number makes the prompt different on each request. Please keep `system` identical from the first turn to the last.

**The `tools` line.** The slice is harmless only if the resulting list is the same on every turn. Set `tools` once when the conversation begins so that it can't vary.

**The trimming branch.** Slicing off the first two entries removes earlier messages. Our code may append to `messages`, but it must never change, reorder or delete what is already there.

**Outside this diff.** Please verify that we store each assistant turn exactly as the API returned it and resend every block in the same order. If any of these edits has to stay, test the code before switching models.

**Scope.** These comments apply because our own code constructs the request. Nothing about the prefix check changes for requests built by the Claude Agent SDK, Claude Managed Agents, Claude Code or claude.ai.